Machines cost money by the hour, and a 3D-rendering studio tracks that in a spreadsheet beside the token cost of its scene-assembly agents. The developer would like a session's spending cap on the self-hosted Claude Managed Agents server to reflect running time as well.

The setting `pricing.session_runtime_per_hour` (environment variable `CMA_PRICING__SESSION_RUNTIME_PER_HOUR`) is the price in US dollars per hour that a session runs. The server uses it when it computes a session's cost for session budgets. Its default is `"0"`, so running time adds nothing until a price is set. In the settings file, the price must be in quotes:

```yaml
pricing:
  session_runtime_per_hour: "0.40"
```

This price is in dollars, whereas a budget's amount is in cents: `"500"` means $5. After the edit, a Docker Compose stack needs `docker compose restart cma-server` and a check that `docker compose ps cma-server` shows `healthy`.